Writing a graduate thesis on how open protocols make choices, Lucía picks the Model Context Protocol (MCP) as a case. She needs to know what was decided about transports, where each idea stands and why, and she assumes she will have to email participants one by one.

The MCP Transports Working Group, which evolves how MCP messages are framed and delivered, treats that visibility as a success criterion. Its decisions, the status of its proposals and the supporting rationale are to remain publicly discoverable in, or linked from, the working group repository, `modelcontextprotocol/transports-wg` on GitHub. The wording allows some material to live elsewhere as long as the repository links to it. Lucía starts at https://github.com/modelcontextprotocol/transports-wg, opens the `proposals` directory for proposals and decision records, and follows links from there.